**Is `max_uses` a hard per-turn ceiling on web searches, no matter what?**

*Planning spend for a long-running Claude research job. We're considering the beta that lets you resume a turn with a token.*

It stops being a per-turn ceiling once you resume that way. Normally, the `max_uses` parameter of Claude's web search tool limits the searches in a single turn on the Messages API. If you resume a turn with a resumption token, which is part of Resumable Messages (in beta), the limit applies to each request separately and no longer to the whole turn.

The turn as a whole can therefore make more than `max_uses` calls. With `"max_uses": 5`, the first request and a token-resumed second request each get their own limit of five, so plan your estimate around the number of requests in the turn.